Documents supplied by clients and emails that arrive from outside count as untrusted input for the briefing agent in Anthropic's anthropics/financial-services repository. Contact with untrusted documents is confined to one of three tiers, `news-reader`, while the other two, `profiler` and `pack-writer`, are marked as not touching them. This three-tier split is the security design of the Meeting Prep Agent managed-agent template.